**I assumed the Mailtrap MCP server only pushes email out and can't report on what was sent. True?**

That's mistaken, because it includes tools for looking at sending activity too. The Mailtrap MCP (Model Context Protocol) server, available as a plugin in the Claude marketplace, has `get-sending-stats` for sending statistics. For email logs it has two tools: `list-email-logs`, which lists the logs, and `get-email-log-message`, which gets a message from them. These three sit in the same tool list as `send-email`, so an AI assistant using the plugin has tools for both sending email and reviewing statistics and logs.